**Q: I did the quick start for the legal-clinic plugin. My understanding is that I can upgrade later, or fix just one part, without being locked into those defaults. Correct?**

Yes, that's right. The legal-clinic plugin in Anthropic's claude-for-legal repository gives a supervising attorney two commands for this after a quick start of its setup interview, the cold-start-interview skill. To go through the whole interview, which you can do at any time, run:

```
/legal-clinic:cold-start-interview --full
```

To redo a single part, name it after `--redo`:

```
/legal-clinic:cold-start-interview --redo <section>
```

The skill has Claude mention both commands in the closing message of the quick start path.